**Q: I've kept books for small shops for years, and most of them don't accrue wages at month end. I take it the payroll-prep skill doesn't start adding accruals unprompted?**

That's right. The Books Sync reference for the payroll-prep skill, in Anthropic's small-business plugin, agrees that most small businesses do not accrue, and says adding accruals to books that have never had them makes the year harder to close, not easier. It tells Claude to ask the owner once whether they accrue and to remember the answer. When the owner does accrue wages at month end, the portion of the pay period worked in the prior month gets an accrual entry and a reversal.